From $0.11 USD to $1.19 USD per solved task is the range across four coding results Anthropic measured at customer billing rates. At the low end, Claude Sonnet 5.5 at its default `high` effort solved 87.6%. Claude Opus 5.5 solved 87.4% for $0.12 USD at `low` and 92.8% for $0.22 USD at its default, `medium`. The $1.19 USD figure belongs to Claude Fable 5.1 at its default `high`, which solved 92.3% in a single run. All four come from Anthropic's SWE-bench Pro subset, so they should not be set beside public leaderboard scores.